Plugins synced from a device to an SSH host live in the user's home directory together with their programs, so an allowlist or a `noexec` mount can block those programs even after Claude Code and the remote server have been preinstalled elsewhere. Uploaded files and the remote server's log, token, and socket are written to the home directory too. Write access to it therefore stays a requirement for Claude Desktop SSH remote sessions when `sshHostProgramsPreinstalled` is `true`.